The Zoom SCIM2 API has 11 endpoint operations, as counted by the SCIM2 reference of the Zoom Plugin for Claude in Anthropic's knowledge-work-plugins repository. An operation here is one HTTP method on one path. The 11 operations are spread over 4 path templates and grouped under 2 tags, which are the labels that organize the inventory. The Group tag holds 5 operations and the User tag holds 6.